**Design note: moving a ticket classifier to structured outputs**

**Context.** Our Python service sorts support tickets into categories. Sorting content is a standard use of structured outputs on Claude Platform, which make the response follow a schema. We will use the JSON outputs feature with `claude-opus-5-6` on the Claude API.

**Prototyping.** Schemas get tried first with the `ant` CLI, whose `ant messages create` command takes the request body as YAML:

```bash
ant messages create <<'YAML'
model: claude-opus-5-6
max_tokens: 1024
messages:
  - role: user
    content: "Categorize this ticket: I was charged twice."
output_config:
  format:
    type: json_schema
    schema:
      type: object
      properties:
        category: {type: string}
      required: [category]
      additionalProperties: false
YAML
```

**Production.** The service uses the Python SDK's recommended method, `client.messages.parse()`, with a Pydantic model as `output_format`:

```python
from anthropic import Anthropic
from pydantic import BaseModel


class Ticket(BaseModel):
    category: str


client = Anthropic()
response = client.messages.parse(
    model="claude-opus-5-6",
    max_tokens=1024,
    messages=[{"role": "user", "content": "Categorize this ticket: I was charged twice."}],
    output_format=Ticket,
)
print(response.parsed_output)
```

The SDK converts the model's schema and sends it as `output_config.format`. After validating the reply, it returns a `Ticket` in `parsed_output`.

**Feature status elsewhere.** Beyond the Claude API, structured outputs are stable on Amazon Bedrock (bedrock-runtime included), Claude Platform on AWS, Microsoft Foundry, and Claude Models on Google Cloud in both Anthropic managed and Google managed forms.

**What is retained.** The feature has qualified zero data retention (ZDR) eligibility, with restrictions for Covered Models. Prompts and outputs are not stored; only the JSON schema is cached, for up to 24 hours since last use. If we later add strict tool use (`strict: true` on tools), these terms extend to it because it shares the grammar pipeline.